**Remote Control changes in Claude Code 2.1.224**

Remote Control lets web and mobile clients attach to a Claude Code session, and version 2.1.224 (August 7, 2026) changed it in four ways. Attached clients began seeing compaction progress and the post-compaction boundary instead of a silent pause. Resets made with `/clear` started propagating to those clients. Connection failures got a persistent indicator with details and a reconnect shortcut, where before there was only an 8-second toast. When a fresh session was created after compaction or `/resume`, the stale server session was archived instead of staying listed as a dead one.